`Code Execution Usage` is the description value under which code execution costs are grouped in the cost endpoint, `/v1/organizations/cost_report`, of Claude Platform's legacy Usage and Cost API for Claude Console organizations. The companion usage endpoint, `/v1/organizations/usage_report/messages`, does not include code execution at all. Within this API, tracking code execution therefore means reading the cost report and checking its description field.